**Q: I'm new to this and never know how to phrase requests. What would I actually type to Claude when using the Livestorm plugin?**

Plain sentences work as the model to follow. The Livestorm listing in the Claude marketplace offers examples such as "Create a product demo event for next Wednesday with a morning and afternoon session" and a request to register 50 signups for Thursday's product webinar. For analysis, it suggests "Show me which registrants attended more than 30 minutes of yesterday's webinar and rank them by engagement" and "Pull attendance and registration numbers for last month's events so I can calculate the show-up rate". An administrative example is "List all team members with admin role across our Livestorm organization".